Dmitri is sketching a database table to record each document his real-estate app sends to Anthropic. He wants the columns to match what the server hands back after a successful upload.

The Claude API's beta Upload File method (`POST /v1/files`) returns a `BetaFileMetadata` object, a description of the stored file. An example 200 response looks like this:

```json
{
  "id": "file_011CNha8iCJcU1wXNR6q4V8w",
  "created_at": "2025-04-15T18:37:24.100435Z",
  "filename": "document.pdf",
  "mime_type": "application/pdf",
  "size_bytes": 102400,
  "type": "file",
  "downloadable": false,
  "expires_at": "2025-05-15T18:37:24.100435Z",
  "scope": {
    "id": "id",
    "type": "session"
  }
}
```

Eight of these fields are flat: `id`, `created_at`, `filename`, `mime_type`, `size_bytes`, `type`, `downloadable` and `expires_at`. The ninth, `scope`, is a nested object with an `id` and a `type` of its own. Dmitri stores those two in separate columns so they are not confused with the top-level `id` and the top-level `type`, which is `"file"`.